The iOS Join/Start Pattern is an example file in the Meeting SDK skill of the Zoom plugin, a Claude plugin for planning, building and debugging Zoom integrations. The plugin lives in the anthropics/knowledge-work-plugins GitHub repository under `partner-built/zoom-plugin`, and the example is at `skills/meeting-sdk/ios/examples/join-start-pattern.md` inside it. It describes two flows for an iOS app: joining a meeting as an attendee and starting a meeting as a host. A short list of guardrails follows, and those apply to both flows.